An IT administrator has been emailing staff a list of which Claude plugins to add and which to avoid, and the list is often overlooked. Her company has salespeople in chat and Cowork and engineers in Claude Code.

Organization controls replace the email, with a separate mechanism for each group. For chat and Cowork, an Owner sets each plugin to one of four states: **Not available**, **Available to install**, **Installed by default**, or **Required**. She needs the Owner role, or an Owner's help, to mark the sales plugin **Required** and an unwanted one **Not available**.

For Claude Code, an admin works in managed settings, where marketplaces can be allowlisted or blocked and plugins can be force-installed. There she can allowlist the company's own marketplace and force-install the plugin that every engineer should have.